Quotes from a freight brokerage's assistant depend on two company functions: a quick distance lookup and a carrier bid request that takes minutes. The developer has Claude write "CALL: distance" in its reply and matches that text with a regular expression, which breaks when the wording shifts.

Tool use in the Claude API replaces this. The tool definition schema, the `tool_choice` options and the handling of tool results are covered at `https://platform.claude.com/docs/en/agents-and-tools/tool-use/overview.md`. For the slow bid request, async tools are worth reading about. The overview is not their only documentation; they have seven pages of their own in the same `tool-use` folder:

- `async-tools.md`
- `make-tool-calls-async.md`
- `async-tool-loop.md`
- `handle-async-tool-output-safely.md`
- `manage-async-tool-calls.md`
- `async-tools-with-other-features.md`
- `async-tool-errors.md`